Musicians who buy a software synthesizer land on a preset browser that Claude Opus 4.5 drafted: white page, purple gradient header, a different shade on every panel. The plugin's author recolors it by hand after each regeneration.

Color has its own entry in Anthropic's sample `<frontend_aesthetics>` system prompt, which exists to steer generated front ends away from generic looks:

```text
- Color & Theme: Commit to a cohesive aesthetic. Use CSS variables for consistency.
Dominant colors with sharp accents outperform timid, evenly-distributed palettes. Draw
from IDE themes and cultural aesthetics for inspiration.
```

Further down, the snippet lists clichéd color schemes to avoid and calls out purple gradients on white backgrounds in particular. For the preset browser, that translates to one committed look, a dominant color with a sharp accent, values kept consistent through CSS variables, and IDE themes or cultural aesthetics as a starting point. The author adds the snippet to the system prompt.